Copying settings from a model channel to its siblings seemed simple to the developer of a car rental firm's branch tooling. The model channel has Claude open a thread under each new message. Saving those settings back to the model channel succeeds, but applying them to a brand-new branch channel returns `400`.

The mode being copied is `{"type": "thread"}`, a `reply_mode` value in the Claude Tag API (beta, Claude Enterprise organizations only). Both `thread` and `always_awake` are limited by availability. Sending either to a channel where it isn't available returns `400`, unless the channel already stores that mode. Resending the model channel's stored mode therefore isn't refused on availability grounds. The new branch channel stores nothing, and `thread` is never available where Claude hasn't been used.

The copy routine should catch this `400` for both modes and send another one, such as `{"type": "automatic"}`.